The maker of a sales-email drafting product is about to change one line in its configuration so that drafts come from Claude Opus 5.6. The product calls Claude Models on Google Cloud (Anthropic managed), and the company already has a zero data retention (ZDR) arrangement in place. The engineer treats the change as routine and queues a quick test call.

One check comes before that call. An organization with a ZDR arrangement should confirm that the arrangement applies to Claude Opus 5.6 before calling the model on this offering. The model ID to watch for is `claude-opus-5-6`. The check covers trial runs too: the introductory Python example for the `AnthropicGoogleCloud` client (in beta) passes `model="claude-opus-5-6"`, so running it unchanged calls that same model. The engineer confirms coverage first and then merges the configuration change.